**Training Data and Working Memory: Two Ways Information Reaches Claude**

Consider a museum that wants a Claude API application to answer visitors' questions about this month's exhibitions. Information can reach the model by two routes, and they operate at different times.

The first route is training. During pretraining, a language model is trained on a large corpus of unlabeled text. Claude's underlying model is autoregressive, so its pretraining task was to predict each next word from the preceding text of a document. Pretraining alone does not make a model inherently good at answering questions or following instructions, and such a model often demands deep prompt engineering skill. Fine-tuning and reinforcement learning from human feedback (RLHF) refine it for a wide range of tasks.

The second route is the context window, the amount of text that the model can refer back to as it generates. This is its working memory, and it differs from the training corpus.

Retrieval augmented generation (RAG) uses the second route. When a visitor asks which gallery holds the ceramics show, relevant passages are first retrieved from the museum's documents, based on that question. The passages then go into the context window together with the original question, and the model uses them to guide its answer.

Through RAG the model draws on information beyond its training data. It leans less on memorization, its factual accuracy improves, and its response is better grounded in evidence. The technique is particularly useful when a task calls for up-to-date information, domain-specific knowledge or explicit citation of sources, and the museum's case involves the first two. The results depend on two things: how good and relevant the museum's documents are, and how good and relevant the passages retrieved for each question turn out to be.